A holding company owns a furniture retailer and a home-repair service. Each has its own Anthropic organization and its own Claude-powered support chat, but all infrastructure lives in a single AWS account. The cloud team hopes to avoid opening another account just to hold safety data.

For Enterprise Frontier Safeguards (EFS), Anthropic's beta Zero Data Retention offering that writes safety data to customer-owned storage, several Anthropic organizations can share an AWS account. The bucket itself can't be shared between them. Every organization needs a bucket of its own, and each bucket needs its own KMS key. Using a bucket ties it to one organization.

The team should therefore create two Amazon S3 buckets and two KMS keys in the existing account: one pair for the retailer's organization and one for the repair service's. Once the retailer uses its bucket, that bucket is tied to the retailer's organization.